Converse, one of the two APIs on Amazon Bedrock's `bedrock-runtime` endpoint, receives Claude's system instructions through a top-level parameter, `system`. Adding system instructions partway through a conversation calls for the other API, InvokeModel. There the capability is known as mid-conversation system messages, and it is available on select models.